**Dates when the Python SDK gained the 5-5 Claude models**

Between late September and early October 2026, the Anthropic Python SDK gained three models. On 2026-09-22, version 1.8.0 shipped inline tool definitions and Model Context Protocol (MCP) tool-list pinning, listed as beta, and brought support for `claude-opus-5-5`. Six days later, on 2026-09-28, version 1.9.0 introduced `claude-sonnet-5-5`. On 2026-10-07, version 1.12.0 gave types to computer and browser toolset tool calls and introduced `claude-haiku-5-5`.